**Routing workflow architecture**

The architecture of a routing workflow follows a general pattern with four parts:

1. The user provides input.
2. A router categorizes the request. The router is usually Claude.
3. The input is forwarded to exactly one specialized pipeline.
4. Each pipeline has its own workflow, prompts or tools.

The request does not fan out to several pipelines. In an application with three pipelines, for instance, the router sends a given input to only one of the three.